**Trimming the tool list mid-conversation**

Hiro's event-planning agent has a `request_catering_quotes` tool that takes about ten minutes. To keep requests lean, his loop drops each tool's definition right after Claude has used it once.

That habit clashes with async tools on the Claude API, which let an application answer a slow call with `"status": "running"` and send the output later. A call qualifies only if its tool is a custom tool that the request defines. Once a request stops defining `request_catering_quotes`, the call to it can't be async.

Hiro changes the loop so that the definition stays in every later request of the conversation, even after the call has ended; otherwise the request returns a 400 error. If he wants Claude to stop calling the tool, mid-conversation tool changes are the route. The wait tool entry `{"type": "wait_20261101", "name": "wait"}` stays in `tools` as well, on a model that supports async tools.